Eligibility for organization webhooks, a Claude API beta, follows three cases, and the first one that fits your organization applies. First, with HIPAA readiness enabled, the organization can't use the feature. Second, an organization that can use customer-managed encryption keys has it. Third, every other organization must contact its Anthropic account team to request access, and that includes one with only customer-owned storage. Until the feature is turned on, organization webhook requests return a `404`.